"Why does my request come back at once, with nothing new in it?" asks a developer whose agent grades practice essays for a test-prep site. He had assumed that the call would wait until the agent did something.

He is using the polling endpoint of Claude Managed Agents, which never waits. `GET /v1/sessions/{id}/events` is a plain paginated GET. It is not a long-poll, meaning that the server does not hold the request open until a new event appears. It returns immediately with a page of the event list.

Two query parameters control the result: `limit`, which defaults to 1000, and `page`.

```
GET /v1/sessions/{id}/events?limit=200
```

To notice new activity by polling, his code has to send the request again later. If he wants events in real time, the separate endpoint `GET /v1/sessions/{id}/events/stream` provides them.